Each month Hana, a technical writer, compiles a digest of AI product updates for a programmers' meetup. She sorts every item by where in the product it appears, what line of work it serves, and what kind of account it applies to. One item on her list concerns cloud coding sessions that can run commands on a person's own computer.

The Claude changelog entry dated November 30, 2026, "Local tools are now available in Claude Code cloud sessions," supplies all three labels. Its surface is listed as Desktop, its department as Engineering, and its account type as Individual. Hana can file it under those exact words. The Desktop label matches how the feature works: Claude Code cloud sessions reach the user's files and commands while the Claude desktop app is open and connected on that computer.